**Q: My Claude Code hook isn't doing what I expect. How do I see what's happening, and how do I tell whether its output is well formed?**

A: The hook-development skill in Anthropic's plugin-dev toolkit recommends two tools. For detailed logs while testing, start Claude Code in debug mode:

```bash
claude --debug
```

The skill says to look there for hook registration, execution logs, input/output JSON and timing information. To validate the JSON that a hook outputs, use `jq`. The skill's own example captures a hook script's output and pipes it through:

```bash
output=$(./your-hook.sh < test-input.json)
echo "$output" | jq .
```

If you edited the hook configuration, restart Claude Code before testing, since hooks load when a session starts.